**Saving weekly planning as a Skill in Claude**

A Skill teaches Claude to complete a task the same way the user does: searching the right sources, including the right information and styling, and saving the result in the correct format. Once a weekly-planning workflow has been refined, the user can create and save it as a Skill. Claude can then complete the planning task automatically in any chat.